`scripts/` is an optional directory inside an Agent Skills skill folder, next to the required `SKILL.md` file. It contains executable code that agents can run. The languages that work there depend on the agent implementation that loads the skill, so support is not uniform across agents. Python, Bash and JavaScript are common options. A script in this directory might have a path such as `scripts/extract.py`.